**Do I lose path variables without a shell?**

*If I convert my Claude Code command hook to the `args` style, there's no shell anymore. Can my script still find the project directory?*

It can. Exec form (with `args` set) and shell form (with `args` omitted) support the same path placeholders, so one such as `${CLAUDE_PLUGIN_ROOT}` works either way. In exec form, Claude Code substitutes placeholders into `command` and each `args` element as plain strings.

Your script can also get its paths from the environment. In both forms it can read the `CLAUDE_PROJECT_DIR` environment variable. When the hook belongs to a plugin, its scripts can additionally read `CLAUDE_PLUGIN_ROOT` and `CLAUDE_PLUGIN_DATA`.